Tomás, a backend developer, wrote a script that tells Claude Code to end its turn when the build breaks. Run by hand, it prints a well-formed JSON object. Inside Claude Code, nothing happens. He then remembers that his shell profile echoes "Welcome back, Tomás" at startup.

His script is a Claude Code hook, a command that runs automatically at a point in the session, and it returns JSON output on stdout. A hook that does this should print nothing but the JSON object there. For a hook that isn't async (one that doesn't run in the background), any other text on stdout keeps Claude Code from reading the object as JSON, and a greeting from a shell profile counts.

Tomás silences the greeting and removes a leftover progress `echo` from the script, so stdout holds only this:

```json
{ "continue": false, "stopReason": "Build failed, fix errors before continuing" }
```